A macOS app built on the Zoom Video SDK needs its app credentials, and these are located at Zoom Marketplace -> Video SDK app -> App Credentials. According to the macOS environment variables reference in the partner-built Zoom plugin (GitHub repository anthropics/knowledge-work-plugins), the variable used for the Video SDK app credential pair is `ZOOM_VIDEO_SDK_KEY`. Its entry in the Required column is a plain "Yes", whereas `ZOOM_VIDEO_SDK_SECRET`, found in the same place, is marked "Yes (server only)".